There is no undo when Claude Code syncs a repository to an artifact that moved over from standalone Claude Design. Before publishing, `/design-sync` has Claude present the artifact's link and the files it would replace or remove. Confirm right away only if their current versions are unneeded. Otherwise say no, save a backup copy, rerun the command, and confirm then. The backup comes from opening the artifact and choosing **Duplicate** in the title menu, which the owner can do for you when it isn't available.